**Q: Here's my shortcut: protect our room booking MCP server with an API key, and have Claude pass the employee's name as a tool input. That gets me the identity without OAuth, doesn't it?**

It gets you a name, but not one you can trust. Anyone on staff could ask Claude to book a room in a coworker's name, and the server would receive that name as an ordinary tool input. The API key doesn't settle it either: on Team and Enterprise plans, all members share one key in the Claude app. Use OAuth for this server. Each person signs in with their own account, and the access token that Claude sends, a temporary secret for one person, tells the MCP server who the staff member is.